A finance partner supporting a ten-person engineering group is asked whether an AI assistant for API work could pay for itself, and he wants a number along with who produced it. Postman has given one for Agent Mode, its Claude-powered assistant for automating API workflows. As reported in Anthropic's case study, Postman estimates that Agent Mode can save individual developers up to 1,150 hours per year.

Postman translates that into nearly $1 million in annual cost savings for a 10-person team, which matches the size of his group. In his model he should label both figures as Postman's own estimate and keep the qualifiers intact: the hours are stated as "up to" 1,150, and the savings as "nearly" $1 million.